Juno, a Claude-based health assistant for chronic illness, keeps a non-judgmental tone on purpose, so people tell it things they might hold back in a live conversation. Its case study also names a risk in that closeness: a model that agrees with whatever a user says can be highly retentive and quietly harmful. "Our aim isn't to be the nicest chatbot in the world," said CEO Marshall Gould. "It's to create something more actionable, to make people healthier."